**Why do my MCP tools on Bedrock have a prefix and a run of underscores? My server doesn't name them that way.**

The gateway adds it. Claude Managed Agents on Amazon Bedrock (beta) gets MCP tools through Amazon Bedrock AgentCore Gateway, and the gateway sets the names with this pattern:

```text
<target>___<tool>
```

The separator is three underscores. A target is whatever you put behind the gateway, such as your own MCP server or an AWS Lambda function. A `search_tickets` tool on a target named `tickets` therefore appears as `tickets___search_tickets`. When you configure a tool in the MCP toolset's `configs` (C#, Go: `Configs`), use the exact name from the gateway's tool list, since the entry applies only with that name.